**Four questions about running Managed Agents sessions from Go**

These answers apply to Claude Managed Agents, reached through the `client.Beta` namespace of Anthropic's Go SDK.

*My agent uses the `auto` permission policy and runs unattended. What should happen when a tool call pauses?*

Under `auto` (Go SDK 1.72.0 or later), a tool call can stop and wait for your approval, and the loop that streams the session's events is where your code replies. If no person is watching the run, reply `deny`. Never write a loop that replies `allow` to every paused call.

*The agent has a broad, do-anything brief. Should I enable `web_fetch` and `web_search` in case it needs them?*

No. These are the two web tools of the agent toolset, and `enabled` should be true for them only when the job, as it has been described, needs the web. A general-purpose or open-ended job keeps both off. If you are building the agent for someone else, tell that person how to switch them on.

*Are async tools configured on the agent or on the session?*

They are enabled on the session, in the `anthropic.BetaSessionNewParams` passed to `client.Beta.Sessions.New`:

```go
AsyncTools: anthropic.BetaManagedAgentsSessionAsyncToolsParamsUnion{
    OfEnabled: &anthropic.BetaManagedAgentsSessionAsyncToolsEnabledParams{},
},
```

*Where can I see the trace of a session?*

Append the session ID to `https://platform.claude.com/workspaces/default/agents/sessions/`. The `default` segment is right for an API key in the Default workspace. For a key in any other workspace, put that workspace's ID in its place.